**Q: Ruby service on Claude Opus 4.5, using `output_format` for JSON replies. What's the field called for Claude Fable 5.2?**

In Ruby it's `output_config.format_`, with a trailing underscore. Code moving from Claude Opus 4.5 or earlier replaces `output_format` with `output_config.format`, and the spelling varies by SDK:

| SDK | Name |
|---|---|
| Ruby | `output_config.format_` |
| Java, PHP | `outputConfig.format` |
| C#, Go | `OutputConfig.Format` |

There is one exception. If your organization uses customer-managed encryption keys (CMEK), structured outputs aren't available for Claude Fable 5.2. In that case send neither the old field nor the new one, and validate the returned JSON in your own code. The same organizations also need to remove `strict: true` from the requests they move.